`/commercial-legal:review` is the command behind two named agents in the `commercial-legal` plugin of Claude for Legal, Anthropic's GitHub repository `anthropics/claude-for-legal`. The Vendor Agreement Reviewer checks a vendor MSA (master services agreement) against the team's playbook and produces a redline memo. The NDA Triager sorts inbound non-disclosure agreements into GREEN, YELLOW or RED so that only the hard ones reach a lawyer's desk. Whatever either agent produces is a draft for attorney review and is not legal advice.

```
/commercial-legal:review
```